**Q: Scaffold limit per task in the science differentiation skill? And does a vocabulary box count?**

Anthropic's `k12-lesson-differentiation` skill caps embedded scaffolds at 1–2 per task in science lessons, and its science reference says not to exceed that. A vocabulary box does not count toward the cap. The reference sorts supports into three types:

- **Embedded scaffolds** count. These are printed on every problem or task, such as an organizer, sentence support or hint text.
- **Header-level features** do not count. Examples are a vocabulary box or a CER frame (a frame for a claim-and-evidence explanation) at the top of the worksheet.
- **Teacher-side tools** do not count. These include support stations available on request and conferring prompts.